`GET /v1/sessions/{sid}/threads/{tid}/stream` is the per-thread event stream of Claude Managed Agents, and it is the only place where a subagent's in-progress text can be read. It accepts the `event_deltas[]` query parameter, which enables live previews (text fragments sent during generation). Those previews stay on the child thread's stream and are never cross-posted to the session-level `GET /v1/sessions/{id}/events/stream`, whose previews cover the primary thread alone. Thread endpoints are beta-gated, so a request without the managed-agents beta header gets a 404.

```
GET /v1/sessions/{sid}/threads/{tid}/stream?event_deltas[]=agent.message
```